**Got `memory_path_conflict_error` back from the Claude Managed Agents memory API. What's conflicting, and how do I find it?**

That `409` from `client.beta.memory_stores.memories.create` means the memory store (public beta) already has a memory, one text file, at the `path` you requested. You don't have to search for it: the error includes `conflicting_memory_id`, the `mem_...` ID of the existing memory.

From there, either create your memory at a different path or change the existing one. Updates are addressed by ID. In this Python example, `existing_id` holds the `conflicting_memory_id` value:

```python
client.beta.memory_stores.memories.update(
    existing_id,
    memory_store_id=store.id,
    content="Dates are ISO-8601.",
)
```